**Q: In the Claude Code Desktop app, can my local copy of a plugin take the place of one my company requires?**

No. In the Desktop app, a plugin your organization requires loads ahead of a same-named plugin supplied through `--plugin-dir` or placed in a skills directory (`~/.claude/skills/` or a project's `.claude/skills/`). When the names match, the required plugin is the one that wins. Terminal sessions of Claude Code have a related rule: a plugin whose id appears in managed settings `enabledPlugins` has the highest precedence there, and a `--plugin-dir` copy whose manifest name matches the id's name part isn't loaded.